On Day 30 of a 100-day run in which Claude looked after a tomato plant, a crash occurred. The Day-30 crash is one of three subjects listed for a Code with Claude session, alongside the system's architecture and something that the session's description terms "emergent care behavior." The session covering all three is titled "Claude and Sol the Trophy Tomato."